**I'm an admin replacing a user's laptop. If I copy their Claude Desktop folders across, what actually comes along?**

Copying is available for Claude Desktop on third-party (3P) when the devices receive their configuration from MDM or from the Enterprise Admin Console, and it's a job for an administrator. These items move:

* Chats, tasks, and Code sessions, along with attached files
* Projects, their instructions, and memory
* Live artifacts (interactive pages), designs, slide decks, and any design systems the user added
* Scheduled tasks, skills, and plugins
* Settings for local MCP servers, plus app preferences

That is more than an export and import carries; an export omits live artifacts, for example. The new device has to meet the copy requirements, including the same platform, OS user name, and home-directory path.